**`/fork` and the prompt cache**

`/fork` in Claude Code starts a new background session from a conversation, and version 2.1.257 improved it to keep the original conversation's prompt cache in that new session. The improvement comes from how the worktree briefing is delivered. It now arrives as a message, whereas it previously came as a change to the system prompt.